A security analyst at a video game studio built a reconciliation job that compares two lists of Anthropic access events. Occasionally it pages him because an entry shows up in the signed record with no match on the Compliance API Activity Feed, and the mismatch soon clears on its own.

That ordering is expected with the Access Transparency transparency log, the beta append-only record of those events. Anthropic writes an event to the log first and serves it on the feed afterward, so an entry can briefly exist in the log alone. The gap is not a discrepancy, and the job should tolerate it.

Events reach the Activity Feed within 2 business days of the access. The log offers no shortcut around that wait: an event enters it only once the event is eligible to be served, so nothing is revealed early.